**Q: Could someone show me a small Python script that prints every rate limit my Claude organization has? Do I need to write my own paging loop?**

You don't need a paging loop. In the Anthropic Python SDK, iterating the result of `client.organization.rate_limits.list()` fetches more pages automatically. This calls the Rate Limits API, so put an Admin API key in `ANTHROPIC_API_KEY`.

```python
client = anthropic.Anthropic()

rate_limits = client.organization.rate_limits.list()

# Automatically fetches more pages as needed.
for entry in rate_limits:
    models = f" ({', '.join(entry.models)})" if entry.models else ""
    print(f"{entry.group.type}{models}")
    for limit in entry.limits:
        print(f"  {limit.type}: {limit.value}")
```

Each entry is one rate limit group. `entry.group.type` gives its kind, and `entry.limits` holds items with `limit.type` and `limit.value`. Check `entry.models` before joining it, since it is null for groups that aren't model groups.